Counting entries is the wrong way to detect the end of the Compliance API Activity Feed, since a response may hold fewer than `limit` activities while further pages remain. The reliable test is `has_more` turning `false`. Until then, older entries are reached by copying `last_id` into the next request, and the prior page by copying `first_id`. Those values travel in the cursor parameters `after_id` and `before_id` respectively, which must not appear together.